`skills/rest-api/references/virtual-agent.md` is a reference file inside the rest-api skill of the Zoom plugin, a partner-built Claude plugin kept in the GitHub repository anthropics/knowledge-work-plugins. The file is an endpoint inventory for the Zoom Virtual Agent API. It mirrors the official OpenAPI document that Zoom API Hub publishes for this product area, and the HTTP methods and paths it lists are generated from that document's `paths` object.